**`"drop_block"` versus `"error"` in a three-turn session**

`thinking.block_binding.prefix_mismatch_behavior` (Claude API, beta header `thinking-binding-controls-2026-08-01`) decides what happens to a thinking block whose preceding content changed. Take a three-turn session on `claude-opus-5-6` in which only the third request has a system prompt. With `"drop_block"`, the third response's `input_transformations` lists the earlier thinking blocks, shown here as type, path, and reason:

```text
thinking_dropped messages.1.content.0 prefix_binding_mismatch
thinking_dropped messages.3.content.0 prefix_binding_mismatch
```

There can be fewer entries if Claude skipped thinking on a turn. With `"error"`, the third request gets the 400 error "The block is bound to a different conversation".